Adaptive thinking is the mode in which a Claude model determines for itself when to think and how much. On Claude Haiku 5.5 (`claude-haiku-5-5`), adaptive thinking is on by default, so a request does not have to enable it. It differs from extended thinking, the manual `budget_tokens` mode found on earlier models. Developers steer its depth with the `effort` parameter.